**Diagnosing a failed CMEK attach with the key policy and CloudTrail**

To learn which principal made a rejected call to your key, open CloudTrail in the account that owns the key and locate the denied `kms:` event; cryptographic calls also reveal their encryption context. Before that step, rule out a policy mismatch by running `aws kms get-key-policy --region <REGION> --key-id <KEY_ARN> --policy-name default` and checking the result against the setup page's policy. After the fix, **Save** retries the attach. This procedure applies to customer-managed encryption keys (CMEK) on Claude Platform on AWS, where attaching exposes key problems because no **Verify** step exists.